**Q: To keep our plugin eval bill down, I've been setting `max_turns` and `timeout_seconds` very low in every case. Is that the recommended way to control spend?**

It isn't. For `claude plugin eval` in Claude Code, use the `--max-cost-usd` flag as the cost ceiling rather than tight per-run limits.

The case settings `max_turns` and `timeout_seconds` default to 10 turns and 300 seconds, and you should raise them for tasks that need more. Setting them low can make runs hit the turn cap or time out. A low `max_turns` also shrinks the shared call budget for `type: agent` mocks, which is four times that value. Cost still deserves a ceiling, because each eval run and judge grader is a real model call on your account.